Three values must be supplied when the chat agent sets up the bug-forwarding action in the email-agent demo from anthropics/claude-agent-sdk-demos: which email to forward, how high its priority is, and which feature or component is affected. These are the string properties `emailId`, `priority` and `affectedFeature`. A fourth value, whether the bug can be reproduced, is the boolean `reproducible`, and it may be omitted. The TypeScript action template `forward_bugs_to_engineering` declares all four in its `parameterSchema`, an object-type JSON schema, and marks the mandatory ones like this:

```typescript
required: ["emailId", "priority", "affectedFeature"]
```